**Stopping Claude from running a custom command unprompted**

You may notice Claude Code running one of your `.claude/commands/` files even though you never typed the command. That happens because custom commands were merged into skills: the old files still function, and Claude is able to invoke them itself. The control that prevents this is a frontmatter field in the command file, `disable-model-invocation`, set to `true`:

```yaml
disable-model-invocation: true
```